**Q: Does Claude accept any key I already have in Azure Key Vault?**

It doesn't. For customer-managed encryption keys (CMEK), the feature that lets you supply your own key, verification fails when the Azure Key Vault key is of an unsupported type or is an AES key shorter than 256 bits. The fix in both cases is to create a key of a supported type and then add that key instead of the old one.

A suitable key can still fail because of the vault around it. The vault's network rules can block Anthropic, so check those rules against the vault settings that Anthropic needs.